In a long session with a data-migration agent, a developer wants the agent to keep splitting work among parallel helpers. Her workaround pastes the full instructions into every turn, and she has no clean way to say the phase is over.

An orchestration mode on the Claude API, a session switch for default subagent fan-out, uses three mid-conversation system messages on different schedules. In Anthropic's Python example:

- `MODE_ENTER` holds the full text and goes out once, when the mode is turned on.
- `MODE_REFRESH` is a single line, repeated only after several user turns have passed.
- `MODE_EXIT` goes out once, when the mode is turned off.

A constant sets the refresher interval:

```python
TURNS_BETWEEN_REFRESHERS = 10
```

She replaces her per-turn paste with this schedule. It works on models and platforms that support mid-conversation system messages.